The thesis-tracker skill in Anthropic's anthropics/financial-services repository holds that an investment thesis should be falsifiable, meaning some evidence could show it to be wrong. In the skill's words, "if nothing could disprove it, it's not a thesis". It pairs this with a second rule: evidence that cuts against the thesis should be tracked as rigorously as evidence that supports it.